To take one customer off the arrangement in which their Claude safety data goes to your bucket or theirs, you have three levers. You can delete their user profile, the API record whose ID their requests carry. You can remove the eligibility mark that you placed on that profile. Or you can move their traffic. These actions make up ending Enterprise Frontier Safeguards (EFS) for a customer, part of the beta for customer traffic.